**Q: We restrict providers in Claude Code's managed settings. Does that matter when we move Claude Desktop from our cloud provider to Claude Enterprise?**

It does. If Claude Code's managed settings set `allowedProviders`, the list has to include `"anthropic"`. Tasks need that value to start in Claude Enterprise. Code sessions and Claude Code in a terminal need it too when they don't use the Claude apps gateway.

Plan for a side effect. After you add `"anthropic"` to the list, or after you remove both gateway keys (`forceLoginMethod` and `forceLoginGatewayUrl`), Claude Code in a terminal also accepts sign-ins from Anthropic accounts outside your organization. To limit those sign-ins, restrict Claude Code login to your organization.